Review by qualified counsel is what should follow any patent research done with the IP Author plugin for Claude, according to the plugin's marketplace listing. The listing classes the output as research support and says it is not a legal opinion. A freedom-to-operate result from IP Author, for example, is material for counsel to review and does not stand as a legal opinion on its own.